One field in the body Anthropic posts to a verdict server currently arrives as an empty object, `{}`, because it is held in reserve for extensions. Server code shouldn't depend on its contents, and it must not break if the field is left out, is included, or contains unfamiliar keys. Its shape is a map from string keys to string values. In the prompt frame of Inference hooks, a Claude Enterprise feature, this field is `metadata`.